A bookkeeping helper for small bakeries, built on Claude Mythos 5.2, condenses early conversation turns in its own code and keeps recent turns unchanged. The developer wants to keep this design and wonders whether writing code to remove the model's earlier reasoning saves more of it than flipping a setting would.

It does not. Under preserved thinking, the Claude API verifies that each `thinking` block still matches the conversation that produced it, and the retained turns no longer match once older history is summarized. Stripping thinking from those turns and sending `drop_block` are equivalent in effect: both lose the same reasoning. They differ in form. The strip is explicit, and it should be deterministic and recorded. `drop_block` is a single field value that lets the API discard the failing blocks. Putting that field into production code enforces the check on every request that carries it, so other history edits should be fixed first.